An on-call engineer, Rafael, approves a tool call remotely and then wonders why his "yes" was never delivered to Claude as a message. He is running the TypeScript `webhook.ts` example of a Claude Code channel (an MCP server that pushes events into a session) with permission relay, which forwards approval prompts to a remote party. This is the intended routing.

After the `X-Sender` check passes, the server tests the body against a pattern:

```ts
const PERMISSION_REPLY_RE = /^\s*(y|yes|n|no)\s+([a-km-z]{5})\s*$/i
```

A match such as `yes <id>` or `no <id>` goes to Claude Code as a `notifications/claude/channel/permission` verdict, with `behavior` set to `allow` or `deny`, and never reaches Claude. Any other body from an allowed sender is forwarded to Claude as a `notifications/claude/channel` event, so a bare "yes" without the five-letter ID counts as chat. Channels are in research preview and need explicit enablement in Team and Enterprise organizations.